# Troubleshooting Persistent Claude Agent SDK Containers

These entries cover containers that stay up and run several `claude` CLI subprocesses for the Claude Agent SDK.

### A follow-up message does not join the active session

In long-running hosting, the container exposes an HTTP or WebSocket endpoint and ties each active session to a long-lived query and its subprocess. Check that mapping first. Then check the mechanism for your language: TypeScript adds turns to an active session through streaming input, whereas Python keeps the session open across turns with `ClaudeSDKClient`.

### No subprocess is ready when traffic arrives (TypeScript)

Call `startup()` to pre-warm subprocesses in advance. If the session's working directory is only revealed by its first request, use `prewarm()` instead.

### Collaborating agents overwrite each other's files

A multi-agent container runs several SDK subprocesses together for agents that work closely, such as a simulation in a shared environment. By default they all inherit the application's working directory. Give each agent its own with `cwd`:

```python
options = ClaudeAgentOptions(cwd="/work/session-a")
```

### One agent picks up another agent's `CLAUDE.md`

`CLAUDE.md` files are memory files. In a multi-agent container, isolate settings loading so that per-agent files do not leak across agents.

### The SDK has no Claude Code binary to spawn

Both the TypeScript and Python SDKs bundle a native Claude Code binary for most installs, and the spawned CLI does not need Node.js installed separately. Some installs are exceptions and need a separate native Claude Code install. The install note in the Agent SDK quickstart identifies them.